The owner of a family-run bakery chain keeps employee records in Gusto. He wants a headcount report and asks his office manager whether their new AI helper comes already linked to a staff records system.

It does not come linked to one. In the HR plugin from Anthropic's knowledge-work-plugins repository, the HRIS category (human resources information system) includes no server. Workday, BambooHR, Rippling and Gusto are listed as options, so his product is among those named.

The plugin's files call this category `~~HRIS`, a placeholder for whichever HRIS the user connects, and any MCP (Model Context Protocol) server in the category works. The office manager has two routes. She can connect an MCP server for Gusto, or she can run the `/people-report` command standalone and supply the context and details herself. That command generates headcount, attrition, diversity or org health reports.